A bank's data analysts work across two divisions, each with its own Claude Enterprise organization. Mei, who handles access, expects to maintain the same list of analysts twice.

One list is enough with centralized management, in beta on Enterprise plans. Groups, which are collections of users who share the same roles, live at the parent organization, the company-level entity with a console at admin.claude.com. A single group can be given roles in any child organization. The admins of each child organization assign those roles inside their own organization.

Mei should know one limit. Group availability, which will let a parent choose which child organizations can see and use each group, isn't available yet. Until it is, every Enterprise child organization admin can see every group under the parent.